**Measuring the size of a threaded conversation**

To find out how many tokens a long agent loop on the Claude Messages API has built up, assemble every message so far, add `system` and `tools`, and run token counting on that complete input with no `thread` field. Counting only the latest continue request would miss the earlier turns stored on the server. This approach is needed for conversations that use message threads (beta header `message-threads-2026-08-12`), since that feature has no token counting support.